A mobile and web maintainer at a gym chain plans to move the member support feature to a newer Zoom SDK version. The feature runs on the website and in an iPhone app, and he wants to know what to tidy up and what to read before he changes the version.

The Contact Center Web preflight runbook in the partner-built Zoom plugin, from Anthropic's knowledge-work-plugins repository, covers this in the step "Confirm Cleanup + Upgrade Posture." It gives three instructions for a Zoom Contact Center integration. End the channel session and release service resources cleanly. In iOS integrations, forward the app lifecycle callbacks. Before upgrading, re-check the release notes for renamed or deprecated methods.

The last instruction fits the runbook's warning that SDK and API names can drift by version. He reads the release notes first and compares them with the methods his code calls.